An engineer building a warehouse inventory assistant is filling in an internal architecture sheet with one row per endpoint and a column for data handling. She wonders whether the live-typing feature, the agent definitions and the environments each need their own answer.

For Claude Managed Agents (beta), one answer covers them. Managed Agents is not eligible for HIPAA, and this holds for all of its sub-features. Event deltas, the live previews of response text, are one such sub-feature. Managed Agents is also not eligible for zero data retention (ZDR), apart from self-hosted Managed Agents under Legacy ZDR.

This status applies to three endpoints:

- `/v1/agents`
- `/v1/sessions`
- `/v1/environments`

Both streams that deliver previews, the session-level stream and the session thread stream, sit under `/v1/sessions`. She can enter "not eligible" for HIPAA in all three rows and note the Legacy ZDR exception beside the ZDR entries.